**Questions and answers: the employment-legal cold-start interview**

The `employment-legal` plugin is published in the `anthropics/claude-for-legal` GitHub repository. Its `cold-start-interview` skill directs Claude through a setup interview whose answers are saved in the plugin's configuration file, CLAUDE.md.

**What does the plugin keep track of?**
The orientation given during setup names three items: an investigation case file structure, a leave register with deadline alerts, and a practice profile made up of the jurisdictional footprint, termination flags and handbook references.

**Does the user have to type everything from memory?**
No. The skill tells Claude to assume the answer already exists in writing, whether it is a handbook, jurisdiction list, matter portfolio, style guide, escalation matrix, playbook or company description. Claude is to prompt for a link or a paste before asking for recall. Whenever an answer would run past one sentence, the standard wording is "Paste a link or a doc, or give me the short version."

**Can setup be finished in more than one sitting?**
Yes. Saying "pause" saves progress, and so does "stop" or "let me come back to this". Running `/employment-legal:cold-start-interview` later resumes the interview. The skill scripts the greeting: "Welcome back. You paused at [section]. Your earlier answers are saved. Pick up where we left off, or start over?" Questions already answered are not to be asked again.

**Why might Claude question a legal fact the user states?**
The skill explains that an incorrect fact saved in the plugin's CLAUDE.md carries into every future output. It ranks catching the mistake at setup among the highest-leverage moments in the product.